**Q: My director wants AI agents working across our whole team soon, and I'm tempted to just switch them on and fix problems as they come. Is there a reason to slow down first?**

There is. Claude Academy's course "Building Effective Human-Agent Teams" recommends looking honestly at your team's readiness before you introduce multiplayer AI, which means bringing agents into the team's shared work. The reason is practical: once you know where the team stands today, you can better plan a launch that succeeds in your organization. The course frames the assessment as five questions, covering information access, ownership, tools, checks on agent work, and a written goal. Answer them truthfully rather than optimistically, then plan the rollout around what you find.